**Regular Bundles under Claude Tag read-only mode: where can people still attach, detach or delete them?**

For every Bundle other than the on-call Bundle and a channel's own Bundle, the result depends on the place. Attaching or detaching it on a channel, group direct message, or workspace is refused. Deleting it is refused while it is attached to a channel, group direct message, or workspace.

Attaching or detaching it anywhere else is allowed, and the Slack defaults (Claude Tag's **Slack** page in claude.ai) are one such place. An allowed attachment can still affect what Claude can use in a channel. These rules cover manual changes in claude.ai and Slack, under the Claude Tag API beta for Claude Enterprise organizations.